The `tres-import-contacts` skill, part of the TRES Finance plugin for Claude Code, imports address book entries from a CSV or XLSX file. Each validated row produces up to two GraphQL mutations. `setCustomAccountName` assigns the contact name to the address. `setCustomAccountNameLabelTags` assigns tags and is called only if the row has tags.

```graphql
mutation SetContactName($identifier: String, $labelValue: String) {
  setCustomAccountName(identifier: $identifier, labelValue: $labelValue) {
    accountTxsSummary {
      accountIdentifier
      displayName
    }
  }
}
```

```graphql
mutation SetContactTags($identifier: String!, $tags: [String]!) {
  setCustomAccountNameLabelTags(identifier: $identifier, tags: $tags) {
    accountTxsSummary {
      accountIdentifier
      displayName
    }
  }
}
```